**Two of my installed Claude Code plugins depend on the same plugin but ask for different version ranges. Does one of them win?**

Neither range overrides the other. When several installed plugins constrain one dependency and Claude Code installs or updates it from git tags, it looks for the highest tag that satisfies every range at once.

Suppose the two manifests contain these entries:

```json
{ "name": "secrets-vault", "version": "^2.0" }
```

```json
{ "name": "secrets-vault", "version": ">=2.1" }
```

Any `2.x` version at or above `2.1.0` meets both, so Claude Code takes the highest tag in that overlap. Ranges with no overlap at all, such as `~2.1` and `~3.0`, can't be combined this way.